**I heard Solvely made it to the top of the App Store's education category. Is that true?**

Yes, according to Anthropic's customer case study of Solvely.ai. The case study lists among its key results that Solvely ranked as the #1 education app on the App Store, with a star rating of 4.8/5. Solvely is an AI learning platform built on the Claude Platform, and the same case study puts its reach at 5+ million students in 120+ countries. The ranking and the 4.8 out of 5 rating are the figures that Anthropic's case study reported when it was published.